**Stopping use of a customer-owned S3 bucket through the Admin API**

The Admin API procedure for retiring a customer-owned Amazon S3 bucket from Enterprise Frontier Safeguards (EFS), a beta feature of Claude Platform, has four steps that run in a fixed order:

1. Detach the bucket from each workspace.
2. Keep the bucket while it drains.
3. Delete its External Storage, which is Anthropic's record of the bucket.
4. Remove Anthropic's access.

Detaching always comes first, and removing Anthropic's access is the final step, done after the External Storage delete has finished.